Two reviewers can examine Claude's Auto mode actions in Claude Desktop on 3P with Amazon Bedrock: the model provider, and a safety check built into Claude Code that steps in when the provider doesn't review. The built-in one ends on February 16, 2027. Announcements about that change call the provider's review "server-side checks" and call Claude Code's built-in safety check "client-side checks".